**TypeScript says a property doesn't exist on the Claude response, but the API returns it**

*New to this. The field is undocumented, so my editor underlines it in red. Is the value even there after `@anthropic-ai/sdk` parses the response?*

It's there. The Anthropic TypeScript SDK neither validates the API's response nor strips extra properties from it, so the problem is limited to the type definitions. You can put `// @ts-expect-error` on the response object, or cast the object to the type that you need. A cast looks like this, with `extra_field` standing in for your property:

```typescript
const message = await client.messages.create({
  max_tokens: 1024,
  messages: [{ role: "user", content: "Hello, Claude" }],
  model: "claude-opus-5-6"
});

const value = (message as Anthropic.Message & { extra_field?: string }).extra_field;
```